**Q: I'm new to this. After enabling Enterprise Frontier Safeguards I noticed something called Access Transparency on my workspace. What does it do, can I disable it, and why has it recorded nothing so far?**

Access Transparency records the occasions when Anthropic personnel access covered data. On Claude Platform, it turns on for a workspace when you turn on Enterprise Frontier Safeguards (EFS) there, and that change is permanent for the workspace, so you can't disable it afterward. As for the missing records, Access Transparency might record nothing for up to 2 hours after it turns on. An empty record in that window therefore doesn't tell you whether any access took place.